**Q: Grounds for a participant leaving a trial entirely, per Anthropic's clinical-trial-protocol skill?**

Five criteria appear in the skill's instructions for protocol Section 7.2, which covers complete withdrawal with no further participation. The participant may withdraw consent for all study procedures, which ends data collection. The participant may be lost to follow-up, meaning that they cannot be contacted despite documented attempts. The investigator may identify a safety concern requiring immediate study discontinuation. The sponsor may terminate the entire study. Finally, the participant may die, in which case the date and cause of death are still collected. The skill is part of the GitHub repository anthropics/healthcare and generates preliminary protocols for drug and device trials.